A junior lawyer finishes a launch review and, to save everyone a click, is about to paste the whole memo into the ticket that the developers, designers and product managers all follow.

The launch-review skill of the product-legal plugin, in Anthropic's claude-for-legal GitHub repository, warns against exactly that move. Its privilege warning says that posting the full privileged memo to a Jira or Linear ticket that is widely shared with engineering, PMs and other non-legal roles may waive privilege. The instruction is direct: "Don't paste the full memo into a broadly-shared ticket."

The memo is internal legal work product, meant only for people inside the privilege circle. For the ticket, the skill has Claude produce a separate redacted comment under the header `## SAFE TO POST TO TRACKER (non-privileged)`. That block, and only that block, is what she should paste.